**Plugin path variables and the Bash tool**

`CLAUDE_PLUGIN_ROOT`, `CLAUDE_PLUGIN_DATA`, and `CLAUDE_PROJECT_DIR` are Claude Code's path variables for a plugin's installed version, its data directory, and the project root. None of them is present in the environment of a command that Claude runs through the Bash tool, whether the command comes from the main session or from a subagent. Skill, command, and agent content uses a different route: a `${...}` reference placed anywhere in the Markdown body is replaced with the path inline when Claude Code loads that content.